**Q: I saw this in a Claude Code `SKILL.md`. Is it telling Claude to go and run git?**

```markdown
## Current changes

!`git diff HEAD`
```

Not quite. That line uses dynamic context injection, which happens before Claude reads anything. Claude Code itself runs the command, `git diff HEAD`, and replaces the line with the command's output. By the time Claude sees the skill content, the current diff is already inlined alongside the instructions.

This is useful in a skill such as `summarize-changes`, which summarizes the uncommitted changes in a git repository and flags anything risky. Because the live diff is in the prompt, the response is grounded in your actual working tree rather than in what Claude can guess from open files.